A warehouse robotics team runs inventory agents on a self-hosted Managed Agents server that crashed at lunchtime. Since then, the session review that was underway has looked permanently in progress. An engineer has toggled the feature off and on three times with no effect.

This is how risk detection behaves after a crash. When the server crashes during a check, that check blocks new checks, and it clears 20 hours after it started. The count runs from the start of the check, so one that began at noon clears at 8:00 AM the next day.

Turning risk detection off and on doesn't clear it, so the engineer can stop trying that and wait. During the wait, the server log can show:

```
waits for an open run
```

That line is consistent with the blocked state, in which new checks are held up by the interrupted one.